Getting Claude API calls back into an application's traces or APM data on `anthropic` Python SDK 1.x is a matter of import order. Version 1.x uses `httpx2`, a fork of `httpx`, and tracing tools such as Sentry's `httpx` integration or OpenTelemetry's `HTTPXClientInstrumentor` patch whatever `httpx` resolves to. If that name already points at `httpx2` when the tool loads, the SDK's requests are visible to it. The function that redirects the name is `httpx2.alias_httpx()`, called at the very top of the entry point, before either the tracing library or `httpx` has been imported.